**Q: Our support chatbot has been running on a different company's LLM, and we're moving it to Claude. I assume I have to rewrite every prompt by hand from scratch. Is that right, or is there a faster way to adjust them?**

A full manual rewrite isn't the only route. The Claude Console includes a tool called the prompt improver, which can automatically adapt prompts that were originally written for other AI models. When you switch a product from another large language model (LLM) to Claude, you can use the prompt improver on the prompts you already have. For your chatbot, that means bringing the existing prompts to the Claude Console and letting the prompt improver alter them for Claude.